Yuki writes her automation scripts in Deno and wants one of them to ask Claude a question through Google Vertex AI. The examples she has seen import from a bare package name, and she wants the form meant for her runtime.

The Anthropic SDK for Google Vertex (`@anthropic-ai/vertex-sdk`), a TypeScript/JavaScript library, supports Deno v1.28.0 or higher. In Deno, the import puts an `npm:` prefix in front of the package name:

```js
import { AnthropicVertex } from "npm:@anthropic-ai/vertex-sdk";

const client = new AnthropicVertex({
  region: 'global',
  projectId: 'my-project-id',
});
```

`AnthropicVertex` is the library's client class. Yuki first confirms that her Deno version is at least v1.28.0, then uses the `"npm:@anthropic-ai/vertex-sdk"` import and sets `projectId` to her own Google Cloud project.